`{"type": "container_upload", "file_id": file_object.id}` is the content block that points the Claude API's code execution tool at a file to analyze. It belongs in a user message. Two things must accompany it: the file has to be uploaded through the Files API beforehand, which supplies the ID, and the request has to include the code execution tool. In the Anthropic Python SDK:

```python
from pathlib import Path
import anthropic

client = anthropic.Anthropic()
file_object = client.files.upload(file=Path("data.csv"))

response = client.messages.create(
    model="claude-opus-5-6",
    max_tokens=4096,
    messages=[
        {
            "role": "user",
            "content": [
                {"type": "text", "text": "Analyze this CSV data"},
                {"type": "container_upload", "file_id": file_object.id},
            ],
        }
    ],
    tools=[{"type": "code_execution_20250825", "name": "code_execution"}],
)
```